On the onboarding page of a property-inspection report tool, a front-end developer needs a control that lets a surveying firm start paying for its Claude usage through its own account. He has three draft labels, a guessed shade of orange, and a logo cropped from a screenshot.

That guesswork isn't needed. The tool uses Linked billing, the part of Claude Platform OAuth that lets an app bill Claude API requests to a customer's Claude organization, and Anthropic documents a button for it. The button is called "Link your Claude organization". Its HTML, CSS, colors, and logo are given at https://platform.claude.com/docs/en/manage-claude/oauth-apps/buttons#linked-billing, so he can drop his drafts and build from those.

The approval itself happens on Anthropic's page at `auth.claude.com`, not in his product. Claude Platform OAuth is a Beta Service: endpoints, parameters, and behavior can change, and it might not be suitable for production use.